**The missing model menu in Claude for Outlook**

The model menu at the bottom of the Claude for Outlook chat pane doesn't appear when the connection offers no model under an ID that Outlook accepts. This applies to Foundry direct (a direct connection to a Microsoft Foundry resource) and to LLM gateways using the default `gateway_api_format: anthropic`. Outlook reads the model family and version from the ID. Serving a supported model therefore isn't enough if its ID is a gateway alias without the Anthropic model ID, or a Foundry deployment name other than the default.